**Which Claude models take `computer_20251124`?**

Eleven models are listed for this beta version of the computer use tool, which needs the `computer-use-2025-11-24` beta header on each request:

- Claude Fable 5.1 and Claude Fable 5
- Claude Mythos 5.1 and Claude Mythos 5
- Claude Opus 5, Claude Opus 4.8, Claude Opus 4.7, Claude Opus 4.6, and Claude Opus 4.5
- Claude Sonnet 5 and Claude Sonnet 4.6

For Claude Opus 4.7, Claude Opus 4.6, Claude Sonnet 4.6, and Claude Opus 4.5, `computer_20251124` is the only route to computer use. Amazon Bedrock accepts it on five more models: Claude Fable 5.2, Claude Mythos 5.2, Claude Opus 5.5, Claude Sonnet 5.5, and Claude Haiku 5.5.